**Q: I spotted `SubagentHandback` in one Claude Code session but not in another. What is it, and why is it inconsistent?**

`SubagentHandback` is the built-in tool that delivers a subagent's final report to whichever conversation receives that subagent's result. The classifier reviews the report first, and delivery comes after that review.

Three conditions explain why it shows up only sometimes. It is provided only in auto mode, so a session in another mode won't have it. It goes to most subagents, but not to forks. It also requires Claude Code v2.1.271 or later. Compare your two sessions on mode, kind of subagent, and Claude Code version, since any of those can account for the difference.